**An uncaught exception in a browser action**

If a driver's browser action raises an ordinary exception that your code doesn't catch, Claude receives an error result and the run carries on. Python formats it as `ClassName: message`, and TypeScript formats it as `Error: message`. To have Claude read your message alone, with the run likewise continuing, raise `ToolError`. One type behaves unlike both in the SDK browser toolset (beta): it halts the run and shows Claude nothing. That type is `ToolsetUsageError`.